A retention analyst at a subscription business already has years of statistical models and wonders whether generative AI means throwing them out. Cox Communications, the third-largest cable provider in the United States, offers an example of building on such work instead. In a Q&A with Anthropic published June 25, 2026, Eric Pace, Cox's Head of AI, described a project the company calls The Cube. It is a six-layer set of data and AI-generated inferences about customer behavior, and it was built on top of the classic machine learning and data science that Cox already had. Pace brought up The Cube when the interview turned to how skeptical leaders were brought along. For the analyst, the relevant point is that Cox kept its existing models as the foundation and added AI-generated inferences above them.